**The Claude Science tab in Analytics**

The Claude Science tab in Analytics shows adoption and session metrics for Claude Science. To reach it, open Analytics from the user menu and select that tab. A second way into Analytics starts from the organization's settings: the Monitor usage link under Organization settings > Claude Science opens Analytics as well.